**Names, helpers, comments and blank lines in the Anthropic SDK for Python**

CLAUDE.md, the contributor guide in the anthropics/anthropic-sdk-python repository, sets several rules for how code explains itself without commentary.

Naming comes first. A thing is named for what it means, not for how it is built. The guide's example is `TRANSIENT_ERRORS`, which describes the kind of error involved, in preference to `RETRYABLE_EXCEPTION_TUPLE`, which describes the data structure. A related rule covers defaults: when one appears in a signature or a docstring, it uses the named constant instead of a copy of the constant's value.

Helpers have to justify their existence by use. A helper with a single caller is inlined. When the same logic appears twice, one helper is kept for it.

Comments are absent by default, and a clearer name is preferred to a comment. Where a comment is needed, it runs to a line or two and states a non-obvious why.

Structure inside a function is shown with whitespace. Statements that make up one step stay together, and a single blank line separates the steps: the guard clauses, the setup, the call, and the handling of its result. The guide illustrates this with the following method:

```python
def retry_delay(self, attempt: int, *, response: httpx2.Response | None = None) -> float:
    if response is not None and (retry_after := parse_retry_after(response)) is not None:
        return min(retry_after, MAX_RETRY_DELAY)

    delay = min(INITIAL_RETRY_DELAY * 2**attempt, MAX_RETRY_DELAY)
    jitter = 1 - 0.25 * random()
    return delay * jitter
```

One blank line divides the early return from the calculation, and the final `return` stays with the statements that compute its value. A short body that does one thing is left packed, and a comment is not used as a separator where a blank line will do.